To run pyvar's 30 regulatory-capital functions from Claude, the Claude marketplace lists a plugin whose included skill is described as running them on the live pyvar.com API. That skill is named pyvar-regulatory, and the plugin that contains it is Pyvar Regulatory. The plugin's marketplace page shows the skill as the item under its "What's included" heading.